The policy-starter skill, part of Anthropic's ai-governance-legal plugin in the claude-for-legal repository, writes a draft AI policy for a decision-maker to consider: a GC, managing partner, executive committee, board, head of IT or head of HR. Its limits are stated plainly. The skill does not finalize, distribute or publish the policy, and it does not even recommend a specific position on the hard calls. It produces the draft and surfaces the choices.